A schema validator at a furniture-assembly help app rejects every key and bucket notification from Anthropic. The developer had marked a workspace field and an error field as required, guessing that a failure notice would include them.

Encryption key and storage events from organization webhooks (beta, Claude API) are small. Inside `data` there are three fields: `type`, `id` and `organization_id`.

```json
{
  "type": "event",
  "id": "whe_2b7e9d4c1a6f8035e2d9b6c3a0f51e84",
  "created_at": "2026-12-02T06:41:19.305127Z",
  "data": {
    "type": "external_storage.failed",
    "id": "estrg_01SDCCSbTxrXDpWc1phhtcfK",
    "organization_id": "org_011CZkZBj9RsYd3wNcHvKq6t"
  }
}
```

An `external_key.*` event identifies a customer-managed encryption key and names no workspace, since several workspaces can use one key. An `external_storage.*` event identifies a customer-owned bucket without giving the cause of the failure or the workspaces that use it. He should drop the two invented fields. To find the workspaces for a key, he lists workspaces with `include_default=true` and matches `data.id` against `external_key_id`.